# Annotated config: what two lines actually grant

The Python call below creates a cloud environment for Claude Managed Agents (beta). Its author intended it to "let the agent read our docs subdomains and install packages."

```python
environment = client.beta.environments.create(
    name="docs-helper",
    config={
        "type": "cloud",
        "networking": {
            "type": "limited",
            "allowed_hosts": ["*.example.com"],   # A
            "allow_package_managers": True,       # B
        },
    },
)
```

**Line A grants less than it may seem to.** The wildcard reaches `docs.example.com`, `www.example.com` and every other subdomain, but `example.com` stays closed. Swapping in the bare name would invert the result: only `example.com` would match, and `www.example.com` would not.

**Line B grants more than its name suggests.** Besides package registries, the flag (`allowPackageManagers` in Java and PHP, `AllowPackageManagers` in C# and Go) opens eight code hosts: `github.com`, `api.github.com`, `codeload.github.com`, `raw.githubusercontent.com`, `objects.githubusercontent.com`, `release-assets.githubusercontent.com`, `gitlab.com` and `bitbucket.org`. The list is Anthropic's to maintain and may change.

**Neither line means "read."** The environment decides access per host and ignores the operation. Once a host is open, the sandbox can send it any request, such as a `git push` or a package publish, using whatever credential the command carries. Go's module services, `proxy.golang.org` among them, are the exception and take only some `GET` and `HEAD` requests.

Lines A and B together matter most when the agent handles untrusted input. A prompt injection that succeeds, meaning instructions hidden in content the agent reads, could use one of these open hosts to copy files out of the sandbox.